**Q: Can Claude draw a chart in the chat?**

Yes. In the unified Claude experience, Claude can build charts, diagrams, and interactive visuals right in the conversation. Unified Claude is the version in which chat and Claude Cowork share one conversation, so you don't choose between them before starting. Describe the chart or diagram you want in the message box, and include the files or links that Claude should work from.

Pro, Max, and Ultra plans offer the unified experience on web, desktop, and mobile. Team and Enterprise plans have it where **Chat and Cowork unified** is turned on. If your message box still shows separate **Chat** and **Cowork** options, it hasn't been enabled for your account yet.